To push settings to members of the closed Claude Science desktop app through device management, an admin deploys one file into the app's default data folder. Every key in it is optional, and its absence does not stop the app from starting. On Windows the file is `%USERPROFILE%\.claude-science\config.toml`, and on macOS and Linux it is `~/.claude-science/config.toml`.